**`BetaManagedAgentsDeltaType` and the `EventDeltas` stream option**

`anthropic.BetaManagedAgentsDeltaType` is the element type of `EventDeltas`, the option that turns on live previews when a Go client opens a Claude Managed Agents event stream (beta). Listing `"agent.message"` requests deltas, meaning partial pieces, of the agent's messages. The Go SDK assembles these pieces through `anthropic.BetaManagedAgentsEventAccumulator`, so application code does not have to join them itself.

```go
stream := client.Beta.Sessions.Events.StreamEvents(ctx, session.ID, anthropic.BetaSessionEventStreamParams{
    EventDeltas: []anthropic.BetaManagedAgentsDeltaType{"agent.message"},
})
defer stream.Close()
```